Feedback on writing without a rewrite is what one command in Anthropic's Claude for Legal law-student plugin offers: it comments on the structure of a student's writing and never rewrites it. That command is `/law-student:legal-writing`. A student who instead wants a grade on an essay in the IRAC legal-analysis format, assessed for structure, issues, rules and analysis, uses `/law-student:irac-practice`.